**Q: I'm going through the Revnu connector before our sales team uses it with Claude. What are the exact tool names for leads, blocklists and workflows?**

The Revnu connector in the Claude marketplace, which connects Claude to the Revnu AI growth agent, has nine tools across those three areas. Its four lead tools are `lead_get`, `lead_note_add`, `lead_update` and `leads_list`; note that `leads_list` uses the plural prefix. Its three blocklist tools are `blocklist_add`, `blocklist_list` and `blocklist_remove`. The two workflow tools are `workflow_delete` and `workflow_pause`. These nine are part of the 24 tools the connector lists in total, and its listing says Claude can browse leads and list, pause or delete existing workflows.